**Adding `web_search` to an agent that has only had local tools so far. Must I rewrite the loop to notice deferred searches?**

Probably not. The Claude Messages API can leave a server tool waiting when Claude calls it alongside a client tool your code runs, but no detection is needed if every `tool_use` response gets the same treatment: assistant `content` returned unchanged, a user message of only `tool_result` blocks, and the same `tools`. The API adds your results to the unfinished turn, runs the waiting tool, and continues.

Later requests must keep three separate messages in order: the first response, your `tool_result` message, the next response. Also return any `container` ID, repeat `mcp_servers` for a waiting `mcp_tool_use` block, and handle `pause_turn`. Resumable Messages (beta) has its own steps.